"Is there a tool for this, and what inputs does it take right now?" Kenji, a freelance automation builder, asks that whenever a client wants something done in GoHighLevel through Claude. He would rather look the answer up than guess.

In the MakeBox for GoHighLevel plugin, listed in the Claude marketplace, the makebox-ghl-api skill handles the lookup. It finds a GoHighLevel capability in the MakeBox MCP catalog, and it then selects a registered tool with its current schema and restrictions. The schema is the structure that the tool expects, and the restrictions are the limits on its use. Kenji's question has both parts covered: the catalog search locates the capability, and the selected tool comes with its schema and restrictions as they currently stand.